Information that already sits in an issue tracker or another system can be looked up again, so an always-on agent should keep a pointer to it rather than a copy. Only what the agent would have no way to retrieve later is worth storing outright. William Hu's Claude Platform guide "Building always-on agents" offers this as a rule of thumb for memory, one of the five core primitives of agents that run indefinitely across many sessions.